After her server shows a shop owner a short form about a refund, a freelance developer has to handle whatever comes back. The owner might fill it in, refuse, or simply press escape, and she needs to know when there is data to read.

In MCP (Model Context Protocol) elicitation, where a server pauses a tool call to collect input through a native form, the response carries one of three actions. The `build-mcp-server` skill in Anthropic's `mcp-server-dev` plugin defines them. `accept` means the user submitted the form, and `content` is present and validated against the server's schema. `decline` means the user explicitly said no. `cancel` means the user dismissed the form, by escape or by clicking away. Neither `decline` nor `cancel` carries `content`, so her refund code should read submitted values only after seeing `accept`.